An interior design assistant has just had Claude summarize four messages about a kitchen remodel. The developer's first draft appends the summary to the end of the history and leaves the originals in place.

On-demand compaction, in beta on the Claude API with the `compact-2026-09-04` header, works by substitution. The returned `compaction` block, which holds the summary and a signature, stands in for the messages it covers. The app removes those messages, puts the block first in `messages`, and adds the next turn after it.

Before compaction, the history is user 1, assistant 1, user 2, assistant 2. The next request contains the assistant message holding the `compaction` block, then user 3. Claude gets the summary at the position the four messages used to occupy, and then reads the homeowner's new question.